Sofia, an analyst on a Team plan, wants Claude Code to read from a popular service her company hasn't set up yet. She runs `claude mcp add --web` with its address, and claude.ai shows a **Request** button.

On Team and Enterprise plans this happens when the address matches a verified directory listing that the organization hasn't added as a connector (an MCP server on claude.ai). The page shows either **Request** or a note on who can add it. Someone allowed to add connectors adds and connects it from the listing. Sofia isn't allowed to, so she clicks **Request** or asks an Owner.

If the command is still waiting, she presses Enter and it ends with `claude.ai doesn't list`. Once the organization has added the connector, she runs it again. These plans require a claude.ai login and Claude Code v2.1.332 or later.